Three Zoom Video SDK headers and one macro set up the Zoom plugin's Windows screen share example. The headers are the API header, the interface header and the delegate interface header, and they come after `windows.h`. On its own line beneath the includes stands the macro `USING_ZOOM_VIDEO_SDK_NAMESPACE`. This preamble belongs to the class `ScreenShareManager`, from the partner-built Zoom plugin in Anthropic's knowledge-work-plugins repository:

```cpp
#include <windows.h>
#include <map>
#include "zoom_video_sdk_api.h"
#include "zoom_video_sdk_interface.h"
#include "zoom_video_sdk_delegate_interface.h"

USING_ZOOM_VIDEO_SDK_NAMESPACE

class ScreenShareManager : public IZoomVideoSDKDelegate {
```